**Avoiding silent contradictions between DPA reviews**

Trust in legal work product erodes when a new review of a Data Processing Agreement contradicts an older review of the same counterparty without saying so. The older review has already shaped expectations about which terms were acceptable, which were flagged and which were settled. That reasoning is why the privacy-legal plugin in Anthropic's claude-for-legal repository has its `dpa-review` skill search the outputs folder for past DPA reviews of that counterparty.